**Contents of a Claude Desktop on 3P export file**

The export file is the zip file that users of Claude Desktop on third-party (3P) create when `exportEnabled` is on. It holds sessions with attached and output files, projects and their files, memory, scheduled tasks, saved skills, uploaded plugins, some app preferences, and designs and slide decks. For local MCP servers, it records commands, arguments, and environment variable names. It also lists the paths of other folders that projects use and of folders and files that scheduled tasks use. When `allowedOrganizationUuids` is set, the file shrinks to sessions, their files, and project names and instructions.